**Q: I've built a few plugins already. I assumed plugin-dev's agent skill expects me to hand-write every agent from scratch. Is that so?**

No. The agent-development skill in Anthropic's plugin-dev toolkit for Claude Code plugins covers AI-assisted agent generation, and it uses Claude Code's own prompt for that. If you do write the system prompt yourself, the skill offers design patterns of four kinds: analysis, generation, validation and orchestration. Validation rules and best practices for agents are covered as well. The skill is intended for three tasks: creating autonomous agents, defining agent behavior, or implementing AI-assisted agent generation.